A requirement that an RFQ never mentions and a requirement that it gives in two conflicting forms are different problems: the first is settled by asking the customer, the second by someone making a decision. Because the remedies differ, the two kinds are kept in separate registers, each recording why an item matters, with every conflicting value and its source written out in the ambiguous one. This separation is Step 3 of customer-inquiry-intake, a skill in the Claude for Manufacturing plugin that Anthropic publishes in its anthropics/claude-plugins-official GitHub repository.